Claude Opus 4.5 and Claude Haiku 4.5 match on thinking type and differ on effort. Both accept extended thinking, the deprecated `"enabled"` type with a `budget_tokens` budget, and neither has adaptive thinking. Both also interleave, meaning they think between tool calls, when the request includes the `interleaved-thinking-2025-05-14` beta. Effort is where they part on Claude Platform: Claude Opus 4.5 takes it together with the budget, and Claude Haiku 4.5 has no support for it.